Dmitri does all his backend work inside tmux and likes to launch tools in a popup with a quick key binding. A Claude Code mod that shows latency heat images gives him only a dimmed caption.

Those pictures are `Image` elements, and drawing one inside tmux has version and placement requirements. When one is missed, the `alt` text shows instead:

* Claude Code v2.1.310 or later
* tmux 3.3 or later
* Claude Code running in a tmux pane, not a tmux popup
* tmux running inside kitty 0.28 or later, Ghostty, or iTerm2 3.5 or later

Dmitri's popup habit breaks the third rule, so he should start Claude Code in an ordinary tmux pane. Further requirements apply too: the tmux options `focus-events` and `allow-passthrough` must be set as required, the mod must pass `png` or `rgba` bytes, and iTerm2 has extra conditions.